Keep a `credential_process` program somewhere the user has no write access when preparing AWS files for Code sessions that Claude Desktop on 3P runs over SSH. Give the config and credentials files a dedicated folder as well, and store them as regular files, because links should not be used. These guidelines concern the folder configured through the managed-configuration key `inferenceBedrockAwsDir`, available since 1.2581.0.